Triage playbooks drafted from a team's past incidents need a test on incidents they never saw before anything goes live. In Anthropic's oncall-kit, an unmaintained reference implementation on GitHub, that test is Phase 3 (Validate) of the `oncall-setup` skill, a set of markdown instructions for Claude. Switching the on-call on is a separate step that comes afterward and begins with the narrowest pieces; the skill calls it Phase 4 (Install).